# Decision guide: should you exclude the dynamic system prompt sections?

The Claude Agent SDK option `excludeDynamicSections` (TypeScript, `@anthropic-ai/claude-agent-sdk` v0.2.98 or later) or `exclude_dynamic_sections` (Python, `claude-agent-sdk` v0.1.58 or later) moves per-user context out of the system prompt so that sessions can share a prompt cache entry. Four questions settle whether to use it.

**Are you on the `claude_code` preset?** The option applies only to the preset object that selects Claude Code's system prompt. With a custom prompt the SDK ignores it. For custom prompts, the TypeScript SDK has a separate mechanism, an array of strings split by the `SYSTEM_PROMPT_DYNAMIC_BOUNDARY` marker, and that array form does not exist in Python.

**What differs between your sessions?** Variation in CLAUDE.md content, working directory, platform, shell or OS version is harmless to the system prompt cache, since Claude Code sends those in the conversation. A differing auto memory location is what splits the cache, and that is the case this option addresses.

**How much do you depend on auto memory guidance?** The moved text always includes the auto memory directory's location and often covers the whole auto memory section. Claude still gets it, but inside a user message, where instructions weigh marginally less than in the system prompt. Claude may therefore apply that guidance less consistently. Turn the option on when cross-session cache reuse is the higher priority, and leave it off when consistent memory behavior is.

**Are you using the SDK or the CLI?** For Claude Code in non-interactive CLI mode, the equivalent is the flag `--exclude-dynamic-system-prompt-sections`.